No credential has to be passed by hand when the default Anthropic SDK client or the `ant` CLI calls the Admin API to manage an organization, because each looks in the environment. That convenience has a catch for anyone switching to OAuth in a terminal that already holds an API key: the key gets used and the token does not. An `org:admin` OAuth token belongs in `ANTHROPIC_AUTH_TOKEN`, and it takes effect only while `ANTHROPIC_API_KEY`, the variable for API keys, is left unset in that shell.